**Quick check before I pick a model: Claude Sonnet 5.6 via Azure-hosted Foundry, and I write my own retry after refusals. Can I avoid paying to cache the conversation twice?**

Yes. The feature is fallback credit: a refusal returns a token, and a retry on another model that sends it is billed as if the conversation had been on that model from the start. On Microsoft Foundry (hosted on Azure), it's in beta on the Messages API for four models: Claude Sonnet 5.6, Claude Sonnet 5.5, Claude Opus 5.5 and Claude Opus 5. Send the `fallback-credit-2026-07-01` beta on both the first request and the retry, and put the refusal's `fallback_credit_token` on the retry.